**Q: Since we host the Claude Managed Agents server ourselves, I figured tool output stays on our network and only the user's latest message goes to the model. Is that correct?**

No. Every model call that a self-hosted Claude Managed Agents server makes includes the conversation up to that point, and that means prompts, tool inputs, and tool results. It all goes to the inference provider, the service that answers model calls, which is the Claude API unless you configure another one. For example, if an agent runs a shell command in your sandbox, the command it issued and the result that came back are part of the conversation carried by the following model calls.